**New to this. I opened a notebook to try the Claude Cookbook example that reads a nutrition label with a tool. What do I install and import before anything else?**

The "Using vision with tools" recipe uses the Anthropic Python SDK plus IPython. Install both from a notebook cell:

```python
%pip install anthropic IPython
```

Then import the three pieces it needs, create the API client, and pick the model:

```python
import base64
from anthropic import Anthropic
from IPython.display import Image

client = Anthropic()
MODEL_NAME = "claude-opus-5-5"
```

Each import has a job later on. `base64` encodes the label image so it can go into the request, `Anthropic` builds the client that calls the Claude API, and `Image` displays the picture in the notebook. The `MODEL_NAME` constant, set to `claude-opus-5-5`, is what the recipe passes as the model.